The `environments` resource in the `claude.googleapis.com` service has seven IAM permissions on Claude Models on Google Cloud (Anthropic managed). Five map to one route apiece:

- `environments.create`: `POST /v1/environments`
- `environments.list`: `GET /v1/environments`
- `environments.update`: `POST /v1/environments/{environment_id}`
- `environments.archive`: `POST /v1/environments/{environment_id}/archive`
- `environments.delete`: `DELETE /v1/environments/{environment_id}`

The last two cover several routes. `environments.get` reads an environment and its work queue, while `environments.processWork` authorizes the actions that a self-hosted sandbox worker takes on work items.